**Can I stop developers' own permission rules from applying in Claude Code?**

*I administer Claude Code for our team. People keep adding allow rules to their own settings files. Is there a switch that limits those? I assume their deny rules would be left alone.*

The switch is `allowManagedPermissionRulesOnly`. It limits which permission rules apply from user settings, project settings, local settings, files passed with `--settings`, and the `--allowedTools` flag.

Your assumption needs correcting, though: the key covers deny and ask rules as well as allow rules. If a deny rule you depend on lives in a repository's `.claude/settings.json` or someone's `~/.claude/settings.json`, copy it into the managed settings your organization deploys, along with any allow or ask rules you still want in force.